Comparing files for a tabletop role-playing game master built on Claude, a hobbyist notices that the data inside `report.html` doesn't match `state.json`. The long campaign setting text appears only once, and some monster lookup results are cut short.

Both differences are intended in Claude API hillclimb eval reports (hillclimb state schema v2), and both apply to the copy of the data embedded in the HTML. First, strings of 1 KB or more that repeat across transcripts are stored once in `strtab`, a map of keys to strings that exists only in the embed and never in `state.json`. Second, tool payloads larger than 24 KB are clipped in the embed, with a pointer to the trace file.

The campaign text is intact, since `hc-adapt.js` resolves the `strtab` references at load. For a clipped lookup result, the hobbyist follows the pointer and opens the trace file.